**Comparison: `/process-doc` and `/runbook`**

Two slash commands in the Operations plugin (from Anthropic's anthropics/knowledge-work-plugins repository) turn a user's description of work into written procedures. They overlap, since both can yield runbooks, but their scope and outputs differ.

| | `/process-doc` | `/runbook` |
|---|---|---|
| Purpose | Document a business process | Create or update an operational runbook |
| Formats | Flowcharts, RACI matrices, SOPs, runbooks | Step-by-step procedures for recurring tasks |
| User input | Describe the process or walk through it | Walk through the process once |
| Enhanced by | Knowledge base (existing docs) | Knowledge base, ITSM |

An SOP is a standard operating procedure, and a RACI matrix records who is responsible, accountable, consulted and informed. ITSM stands for IT service management.

The README illustrates the first command this way:

```
/process-doc employee offboarding
```

After the user describes offboarding, the result is a complete SOP that contains a flowchart, a RACI matrix and step-by-step procedures.

For the second command, the example is:

```
/runbook monthly close process
```

One walkthrough is enough for the process to be written up as a repeatable runbook, complete with checklists, troubleshooting and escalation paths.

Neither command needs an integration. Like every command and skill in the plugin, they work standalone from what the user provides, and MCP connectors add to that. The difference in connectors is that `/runbook` is "supercharged" by ITSM as well as a knowledge base, whereas the README pairs process documentation with a knowledge base alone.